Rosa maintains her company's internal tools. She has been handed the ID of one version of a Claude artifact and asked to add a button that fetches what that version says. She needs the exact HTTP method and URL before she can wire anything up.

The call she wants is Download artifact content, an endpoint of the Compliance API in the Claude API. It is a GET request, and the version's ID goes inside the path, just before the final `/content` segment:

```
GET /v1/compliance/apps/artifacts/{artifact_version_id}/content
```

Rosa replaces `{artifact_version_id}` with the ID she holds, a string such as `claude_artifact_version_abc123`, and sends the request to `https://api.anthropic.com`. The endpoint is provided for compliance purposes, and its response is the full text content of that artifact version.